**Q: I'm new to the Braze connector for Claude and want to look at trends in events. Which tool names should I know?**

Three event tools appear in the Braze connector's listing in the Claude marketplace: `get_events`, `get_events_list`, and `get_events_data_series`. The first two have similar names but are listed as separate tools. The listing also includes `get_custom_attributes` and `get_dau_data_series`. All five names begin with `get_`, and none is among the connector's write tools, which are limited to content blocks, email templates, and media library asset uploads. Events are one of the 16 categories of Braze tools that the connector opens up, and analyzing trends is one of its stated uses for Braze marketers.